`workflows.predefined_agents` can be shorter than `subagents.predefined_agents` on the same lead agent in Claude Managed Agents (beta). An engineering lead might list its reviewer, its test writer and `{"type": "self"}` (a copy of itself) for direct spawning, yet give workflow runs the reviewer only. The short list matches a `system` prompt where a run has one job: handing each changed file to a reviewer. In the Python SDK, with `reviewer` and `test_writer` already created:

```python
multiagent={"type": "multiagent_20261001",
            "subagents": {"type": "enabled", "predefined_agents": [reviewer.id, test_writer.id, {"type": "self"}],
                          "inline_agents": {"type": "disabled"}},
            "workflows": {"type": "enabled", "predefined_agents": [reviewer.id],
                          "inline_agents": {"type": "disabled"}}}
```